An automation engineer at a university wrote a job that reminds the organizer to review results once a staff questionnaire in Claude stops taking answers. It fired for one questionnaire and stayed silent for three others that have finished.

The job listens for `claude_survey_closed` in the Claude API's compliance activity feed:

```
GET /v1/compliance/activities?activity_types[]=claude_survey_closed
```

This activity records only an early close: an organization admin closed an in-app survey before its end date, which ended the collection of responses. The record identifies the survey by `survey_id`, a tagged ID such as "srvy_01HX...". A survey that simply reaches its end date records no event, which explains the silence for surveys that ran their full course. The engineer can keep this activity for early closes but must trigger the other reminders some other way, such as from end dates the organizer supplies.